The `k12-lesson-differentiation` skill, from Anthropic's GitHub repository anthropics/k12-teacher-skills, sets page limits on what it produces for ELA (English language arts) lessons. Its teacher document, the differentiation plan that covers all tiers in one place, may run to a maximum of 3 pages. Each student material may run to a maximum of 2 pages. The limits are stated in the ELA mapping of the skill's `references/ela.md` file.